Orchestrator self-restraint is a rule in the math-olympiad skill that extends the no-web policy beyond the deep-mode agent to the orchestrator, the agent coordinating the workflow. The orchestrator must not web-search the problem "to help" the deep agent, and it must not Fetch an AoPS thread "just to check the answer." The skill's reason is that doing so contaminates its output and misrepresents its capability.